A translation agency found that Anthropic had switched off its alert URL after a week of server errors. The server is repaired, and the developer is about to delete the registration and create a new one.

There's no need to start over. An organization webhook endpoint, the URL where Anthropic sends events about your organization (beta on the Claude API), can be turned back on with an Admin API update. This works whether you disabled it or Anthropic did so automatically:

```http
POST /v1/organizations/webhooks/{webhook_endpoint_id}
anthropic-beta: webhooks-2026-10-07

{"state": "enabled"}
```

Use the endpoint's ID, which starts with `wep_`. Re-enabling doesn't bring back what was missed, since events for a disabled endpoint are skipped and not sent later. The agency should follow up by checking the keys or buckets behind its event types.